`Authorization: Sentry-Bearer <token>` is the only form in which Sentry's hosted MCP server accepts an organization-issued token, meaning an org auth token or an internal integration token. The Sentry triage Managed Agents quickstart's README calls such tokens, which are not tied to a user's session, the standard answer for unattended automation in SSO-enforced organizations. The scheme name is a fixed property of `mcp.sentry.dev`. It is the same for every organization and is not something an organization configures.